**Which Claude models have a documented upgrade path to Claude Opus 5.6? I maintain a mixed fleet and want to know whether one plan covers all of it.**

Anthropic's migration checklist for Messages API code moving to Claude Opus 5.6 (`claude-opus-5-6`) covers ten starting models. Seven are Opus models: Claude Opus 5.5, 5, 4.8, 4.7, 4.6, 4.5, and 4.1. Three are Sonnet models: Claude Sonnet 5.6, 5.5, and 5.

One plan won't fit the whole fleet, because the steps depend on where each service starts. Some steps are shared by all ten, such as updating the model ID. Others are narrow: removing prefilled assistant turns is listed only for Claude Opus 4.5 and 4.1. Agents on Claude Managed Agents follow separate steps for moving to a new model.